**Support runbook: reports about advisor consultations**

Use this runbook for tickets about sessions on Claude Managed Agents (beta, header `managed-agents-2026-04-01`) whose agent has an advisor, a model that the primary thread consults mid-turn in a thread named `anthropic.advisor`. Advisor models are unavailable on Amazon Bedrock.

**Ticket: "The consultation is taking too long."**
Find the advisor thread's ID and send `user.interrupt` with it as `session_thread_id`. Only that consultation is abandoned. A session-level `user.interrupt` isn't scoped that way; it terminates the advisor thread and delivers no advice.

**Ticket: "The agent carried on after a consultation failed."**
This is expected. Failed and interrupted consultations leave the turn intact, and the agent proceeds after a generic notice. One cause to check is the model pairing, which is tested again as each consultation starts. The advisor has to meet a minimum capability level, and the agent's model can't be more capable than it; equal capability is allowed. The advisor tool's model compatibility table lists valid pairs, and `claude-sonnet-5` advised by `claude-opus-5-6` is one example. At agent save or session creation, an invalid pair produces a 400 validation error instead.

**Ticket: "The thread ended and our UI shows no advice."**
Check whether the client stopped listening at `session.thread_status_idle` or `session.thread_status_terminated`. The `agent.thread_message_received` event with the advice can follow both. Also confirm that the client isn't waiting for `advisor_tool_result` blocks, which belong to the Messages API advisor tool.

**Ticket: "The advice used to be readable and is now a placeholder."**
An advisor model's policy can change with no API change. The agent still reads the full advice server-side when clients get `[{"type": "redacted"}]`. Update the client to handle `text` and `redacted` blocks, and make sure it doesn't send `redacted` blocks back in an event, which draws a 400 validation error.